**Letting called services join a Claude Code trace**

A service or script that Claude Code calls can contribute spans to the same trace, provided it learns that trace's identity. Claude Code can supply it on model requests, on MCP (Model Context Protocol) requests that use `http` or `sse`, and to local commands. Requests receive a `traceparent` header and commands receive a `TRACEPARENT` environment variable, subject to provider and base URL conditions. What travels is W3C trace context, and it is passed only while Claude Code's beta tracing is active.